After an evening of tweaking his setup, a freelance web developer finds Claude Code misbehaving. He is about to move his configuration files out of the way one at a time to find the culprit. The Claude Code CLI has a quicker test, which starts the session with his customizations disabled:

```bash
claude --safe-mode
```

The flag exists for troubleshooting a broken configuration. It is also useful for checking whether a customization is what triggers automatic model fallback. Passing it sets `CLAUDE_CODE_SAFE_MODE`.

Safe mode is not the same as `--bare`. With `--safe-mode`, authentication, model selection, built-in tools, and permissions all work normally, so he can keep working while he tests. One limit matters when he reads the result: some managed configuration stays on in safe mode, so the flag doesn't rule that configuration out as the cause.